**Q: I work in security. As I read it, Claude Duet can't pull cookies out of its browser, but it still ingests page content. Correct?**

Correct on both counts, according to Anthropic. Whatever a site runs stays on the browser machine: the site's code and cookies don't reach Claude Duet's memory or your connected apps, and none of the agent's commands can read cookies out of the browser.

Three things do come back, because the agent has to read them to do its job: the page's text, screenshots if used, and downloads. Anthropic gives this as the reason Claude Duet has its other checks and also uses the prompt-injection safeguards described in Anthropic's browser-use research.